**Q: I've drafted our interim analysis plan using the FDA clinical protocol template from the anthropics/healthcare clinical-trial-protocol skill. What should it say about monitoring and the effect on our final results, and what else should it line up with?**

A: Section 9.4.6, Planned Interim Analyses, asks you to state how endpoints will be monitored, the frequency of monitoring, and the specific definitions of your proposed halting guidelines. If an interim analysis is being done, discuss its impact on the final efficacy analyses, particularly on Type I error. For alignment, compare your draft against Section 7, Study Intervention Discontinuation and Participant Discontinuation/Withdrawal, because 9.4.6 should be consistent with it.